A language school's developer wants a teacher's video in the top-left corner of a custom Zoom layout, along with a larger illustrated image drawn on a canvas.

The zoom-apps-sdk skill in the partner-built Zoom plugin for Claude shows how to do this with the Layers API, the Zoom Apps SDK feature for immersive video layouts and camera overlays. After immersive mode starts, `drawParticipant()` positions a participant's video feed, chosen by `participantUUID`. `drawImage()` adds an overlay image from `imageData`, for example `canvas.toDataURL()`. Both take `x`, `y`, `width`, `height` and `zIndex`:

```javascript
await zoomSdk.runRenderingContext({ view: 'immersive' });

await zoomSdk.drawParticipant({
  participantUUID: 'user-uuid',
  x: 0, y: 0, width: 640, height: 480, zIndex: 1
});

await zoomSdk.drawImage({
  imageData: canvas.toDataURL(),
  x: 0, y: 0, width: 1280, height: 720, zIndex: 0
});
```

She replaces `'user-uuid'` with the teacher's identifier.